**Will my company's sign-in system work for Claude Code SSO?**

If it offers only SAML or LDAP, the answer is no, because those aren't supported. If it complies with OpenID Connect (OIDC), the answer is yes, whether it is Okta, Microsoft Entra ID, Google Workspace, Keycloak, Dex, PingFederate or a different compliant product. An OIDC identity provider is one of the prerequisites for running Claude apps gateway, the self-hosted service through which Claude Code developers authenticate with corporate single sign-on.